A "We Are / We Are Not" table and a tone-by-context matrix are the two structures specified for guidelines made with Brand Voice, Tribe AI's plugin for Claude Cowork. They appear in a single, unified set of guidelines synthesized from the findings across the user's sources, such as documents, transcripts and a discovery report. That synthesis is the third of seven steps listed in the `/brand-voice:generate-guidelines` command.